**Design note: audiences and credentials in the workload authorization grant flow**

A self-hosted Claude Managed Agents deployment signs workload authorization grants and trades them for access tokens to MCP servers. Up to three credentials take part, and each has its own audience rule.

The *grant* is a JWT with the `typ` header `oauth-wag+jwt`, from the Workload Authorization Grant draft specification. The deployment sends it under RFC 7523's JWT bearer grant type, along with `resource` and `scope`. Its `aud` holds the authorization server's issuer URL.

The *client assertion* exists only when the authorization server requires a client. That client is registered with `private_key_jwt` under the deployment's key set, and its ID must be something other than the deployment's issuer URL. The assertion's `aud` is also the authorization server's issuer URL, and its `exp` falls 150 seconds after its `iat`. The client may use only the JWT bearer grant type, and each `jti` is accepted once.

The *access token* is a short-lived bearer token whose audience only the MCP server in `resource` accepts. One overlap needs care. Some authorization servers also issue the deployment's single sign-on tokens. Such a server must get the `audiences` of the deployment's `auth.issuers` entry and keep those values out of agents' tokens, since an MCP server could otherwise call the deployment's API.

The MCP server enforces its side by verifying or introspecting each token before acting. It checks audience along with issuer, expiry, and scope, and it never places tokens in tool results or descriptions.